`/eval-builder`, the Claude Code command that tests `/code-review` on a repository's past bugs, is in public beta. It requires Claude Code v2.1.346 or later and a Claude subscription. API keys aren't supported, so if the `ANTHROPIC_API_KEY` environment variable is set in your shell or settings, remove it before you start Claude Code. On a Claude subscription, organizations that have HIPAA enabled can't use `/eval-builder`.